A plant with no memo template on file still receives a trade study memo, along with a statement of what format it follows. Prior trade studies are the first substitute and a neutral memo structure is the second. Where no prior trade studies exist either, the neutral structure is used with a note that the plant's own format was unavailable. Naming the format matters because the `onboarding` skill's gaps list, its list of what is still missing, promises this exact degradation. These instructions to Claude come from the `trade-study-report` skill in Anthropic's Claude for Manufacturing plugin.